For a server packaged as an MCPB bundle to read an install-time setting as `process.env.ROOT_DIR`, the manifest has to declare that exact name and map the setting to it:

```json
"ROOT_DIR": "${user_config.rootDir}"
```

Nothing creates such variables automatically. Auto-prefixed names do not exist in MCPB, and neither does any `MCPB_CONFIG_*` convention, so the author chooses each variable name and connects it to a `user_config` key by hand. Those declarations go in the manifest's `server.mcp_config.env` object.